The Claude Design canvas is the workspace where a design appears. It opens next to the conversation in which the design was requested, and it can be panned and zoomed. Every screen of the design is placed on an artboard of its own, so a settings page and a checkout page in the same prototype occupy two separate artboards on the canvas.